**What a Claude Code feedback report carries**

A feedback report filed from Claude Code doesn't travel alone: the whole current conversation goes to Anthropic with it, for use in improving Anthropic's products and safety models in the future. This holds for people whose personal account is on Pro, Max, or Ultra and who have used Claude Science with that account. Two commands at the prompt submit such a report:

```
/bug
/feedback
```